**Q: We'd rather not enable another beta. How can a Claude tool loop get a reminder each turn while still hitting the prompt cache?**

Put the reminder in a text block in the user message, after that message's `tool_result` blocks (the blocks that return tool output to Claude). Then never delete it. On the following turn, append a fresh reminder the same way and keep every earlier copy in the history.

Keeping the copies is the important part. The Claude API's cache is a prefix match, so removing an old reminder changes the messages and invalidates cached content from that point on. This pattern is the fallback when you aren't using the `mid-conversation-system-clear-at-2026-08-21` beta, which offers turn-scoped system messages through `clear_at: "next_user_message"`.